The create call for Claude API user profiles, `POST /v1/user_profiles`, produces a new profile each time it runs, because it isn't idempotent. A `reference_id` (your own ID for the end customer) that matches an existing profile doesn't change this. Make the call once per end customer, ahead of the first request sent with the profile's ID; many integrations do it at onboarding. Then store the returned `uprof_` ID and reuse it.